Anthropic's product-management plugin, through its competitive-brief skill, attaches two warnings to competitive briefs. Pricing is hard to compare fairly, so a brief should note caveats such as different packaging, usage-based vs seat-based models and enterprise custom pricing. Competitive analysis also has a shelf life, so a brief should note its date and flag the areas that change quickly.